**Q: My understanding is that once tools are turned on, Claude executes functions by itself. Is that right?**

No. In tool use on the Claude API, the model never runs anything on its own. What Claude produces is a structured request asking for an operation. Something else then performs that operation: either your code or Anthropic's servers, depending on the tool. The result flows back into the conversation, and Claude continues from it.

If you define a tool that writes a file, for example, Claude emits the request for the write, and the file changes only when your application carries it out. With a tool such as `web_search`, Anthropic's servers do the executing. In neither case is the model the thing running the code.